At a property-management firm, a leasing agent clicked "Always allow" for a connector tool that edits tenant records, and later found changes that she had never reviewed. The administrator of the firm's third-party (3P) Claude Desktop deployment wants that choice gone for tools that can change data.

Claude Desktop v19.9903.0 (2026-12-10) added the 3P setting `mcpWriteToolsAlwaysAllowEnabled` for this purpose. Set to `false`, it stops people from choosing "Always allow" outside Code for connector tools that aren't marked read-only. Approvals that people had already saved for those tools stop applying there.

Two limits matter. The setting covers use outside Code only, and scheduled tasks are an exception, because saved approvals still apply in them. The administrator sets `mcpWriteToolsAlwaysAllowEnabled` to `false`, which also ends the agent's earlier approval outside Code, apart from scheduled tasks.